**Certificates** on a Claude Enterprise MCP tunnel's page is what the Owner compares with the engineer's list of expected certificate authorities (CAs) after a token leak, and the Owner checks each token as well. A certificate or token is unknown when no cluster or host uses it and no Owner recognizes it. The Owner revokes it, unless the exception for a CA with no recorded fingerprint rules that out. Revoked or not, the next move is to respond to a compromised MCP tunnel.